Customers of an online furniture shop often paste product links into their messages to a support agent. The operations analyst responsible for the agent needs to confirm whether it is permitted to retrieve those pasted addresses.

The shop's agents can be read with the Anthropic Terraform provider, a public beta, through its `anthropic_beta_agents` data source. Under the configuration of the `web_fetch` tool is the attribute that settles the matter:

```
items.tools.agent_toolset_20260401.configs.web_fetch.url_sources.user_input
```

`user_input` is read-only and states whether URLs in the text of user messages may be fetched. A null value means the attribute was not set, and in that case such URLs are allowed. The analyst should read null as permission for the pasted links. Links from tool results are covered separately, by the sibling attributes `client_tool_results` and `server_tool_results`.